**`raise` inside a `@beta_tool` function**

A `raise` statement is how a `@beta_tool` function in the Anthropic Python SDK reports failure. The function body contains no `is_error` flag, the marker that labels a tool result as failed in a hand-written loop. Wrapping the error is the job of the beta tool runner, `client.beta.messages.tool_runner()`, which does it internally.

```python
if attendees and len(attendees) > 10:
    raise ValueError("Too many attendees (max 10)")
return json.dumps({"event_id": "evt_123", "status": "created", "title": title})
```